Java's `GoogleCloudBackend` connects the Anthropic SDK to Claude Models on Google Cloud (Anthropic managed). It's in beta, and it resolves Google credentials and builds the base URL from the project, location and workspace ID. A build declares two artifacts for it, both at version 3.27.0. In Gradle:

```kotlin
implementation("com.anthropic:anthropic-java:3.27.0")
implementation("com.anthropic:anthropic-java-google-cloud:3.27.0")
```

Maven builds declare the same pair as dependencies with the group ID `com.anthropic`.